Does one detour to another model wipe out everything Claude worked out about a sick hive? The developer of a beekeeping journal wonders this after routing a single turn from Claude Fable 5.1 to Claude Opus 5.5, which can't read Claude Fable 5.1's thinking blocks (its saved reasoning).

Nothing is wiped. Under preserved thinking, the Claude API drops unusable blocks for that request without altering the messages the app sent. The drop also isn't treated as a change to the conversation, which matters because a real change to earlier content makes later blocks fail the prefix check. Blocks from both models therefore remain valid, and Claude Fable 5.1 reads its own again when the journal switches back.

Permanent loss in a model switch happens only when the app's own code deletes the thinking, so the journal should keep every assistant turn intact.